Moving a workload from the Claude API to an AWS-based offering raises the question of which models keep preserved thinking, the feature that settles which earlier reasoning Claude can use. One offering lists Claude Haiku 5.5, Claude Sonnet 5.5 and 5.6, Claude Opus 5.5 and 5.6, and Claude Fable 5.1 and 5.2, so only Claude Mythos 5.1 and Claude Mythos 5.2 are missing. That seven-model offering is Claude Platform on AWS.